An old forum post shows a hobbyist how to send star-party observing guides to Claude, and the snippet includes the string `files-api-2025-04-14`. He is building a telescope-booking app in Ruby with a freshly installed Anthropic SDK and wonders whether to copy that string too.

He can leave it out. `files-api-2025-04-14` is the beta header from the period when the Claude Files API was in beta. The Files API has since left beta, and Ruby code on SDK 1.64.0 or later no longer sends the header. It calls `client.files` instead:

```ruby
require "pathname"

guide = client.files.upload(
  file: Anthropic::FilePart.new(Pathname("observing_guide.pdf"), content_type: "application/pdf")
)
```

The one thing to confirm is the installed version of the Anthropic Ruby SDK, since header-free use of `client.files` needs 1.64.0 or later.